**Skills, plugins and prompts in Claude Code 2.1.283**

Permission rules for skills in Claude Code take the form `Skill(...)`, and version 2.1.283 adjusted how three such patterns behave. The first concerns a name. Version 2.1.282 had reserved `claude-ai`, and 2.1.283 reverted that reservation. Skills, commands and workflows called `claude-ai` load again, as do MCP servers' skills and prompts with that name, and a rule such as `Skill(claude-ai:*)` is an ordinary prefix rule.

The other two patterns are deny rules whose reach grew. `Skill(anthropic-skills:<name>)` covers the named skill even when it arrives as a plugin delivered by Claude Desktop. `Skill(skill:<name>)` matches the skill by its alias and by its display name.

Authors of skills also received a review tool. The command `/doctor prompt-audit`, which can equally be typed as `/checkup prompt-audit`, examines CLAUDE.md files, skills, agents and commands and looks for prompting patterns that were written for older models. When it runs on Claude Code configuration, the report opens with stale paths, stale commands and instruction files that contradict each other. Thinking keywords that Claude Code documents are kept.

Plugin authors face one new requirement. If git is installed, `claude plugin eval` needs git 2.31 or later. On an older git the run is refused, and the message names the version.